When a Claude API call made from inside a Claude Managed Agents cloud sandbox starts failing, check whose credential it carries and how the sandbox's network access is set. Calls with an API key or token from another organization are among those the API has rejected, starting December 15, 2026, from sandboxes with `limited` network access. Because the rollout is staged, one sandbox can see the error before another does.